**Nine skills or seven**

Two skill counts appear in a single Claude marketplace listing: 7 in the short tagline and 9 in the longer description. The description also names the five areas that the skills cover, which are web scraping, search, structured data feeds, a guided scraper builder and access to MCP tools. The listing with these differing numbers is the one for Bright Data, a plugin for Claude Code.